Server-executed tools on the Claude API, meaning tools that Anthropic runs, such as web search, have five mechanics in common. These are the `server_tool_use` block that reports a call, continuation after a `pause_turn` stop reason, turns that mix server tools with client tools run by the developer's code, Zero Data Retention (ZDR) eligibility, and domain filtering.